# Decision guide: how Doppel matches a model to a job

Doppel, the phishing-defense company in an Anthropic customer case study, chooses models by testing them. For each main workload, its Applied Cyber team of red-team and blue-team specialists keeps a golden dataset, which is a set of labeled examples, and a sealed holdout set that models are never tuned against.

**If the work is high-volume,** as alert triage is, the team fixes an accuracy bar first. It then picks the model with the best cost-performance tradeoff.

**If the problem is among the hardest,** it goes to the most capable models. In Doppel's self-healing detection system, which learns from its own misses, the case study puts the highest accuracy bar on diagnosis. A wrong call is most costly there, since whatever the model concludes gets distilled into the rest of the pipeline. The job is to read a miss and the classifier's reasoning and find the general principle behind it, not to write a rule for that one email.

**If cost is the question,** Doppel measures it by results. In a deep-pivoting test from October 5 to 14, 2026, the team ran Claude Opus and Claude Sonnet on the same stream of alerts; pivoting means following a threat actor's unique traits to related sites. According to the case study, each Claude Opus run cost about twice as much but found about three times as many distinct domains, at about 30% lower cost per domain.

**If a new model ships,** an automated suite runs it against the golden datasets and the holdout set and compares its accuracy and cost with the current model's, usually within a day. The machine learning engineer who owns that problem area decides whether to switch.